Diff-before-run review is the recommended setup for certain artifacts in eval hill-climbing, where a Claude-powered app is changed each round and rescored on a fixed eval. In this mode every round's diff is shown for a yes/no before the round executes. It is recommended when the loop edits customer-facing copy, legal, medical or regulated content, or anything the user said a human must own. The default remains apply-then-review: the change goes in and the user examines the result. The chosen mode is recorded as `_state.json.approve_each_round`.